**Rolling out new Claude Desktop settings through an existing gateway**

An administrator who wants to deliver a newly introduced Claude Desktop setting through the Claude apps gateway does not have to upgrade the gateway first. That became true with Claude Code 2.1.295 on October 8, 2026. A warning appears at startup when the schema bundled with the gateway fails to recognize the setting, but the gateway still comes up and serves it as a `desktop` policy key.